A third Lead from the same organisation would break a rule of the Model Context Protocol (MCP) Governance Working Group, which caps Leads from one organisation at 2. The cap has to hold for the whole term, and keeping it counts among the measures by which the group's charter judges success at the six-month mark. The charter's name for this limit is the org-diversity invariant.